"Advanced Table Extraction" in the research-agent `pdf` skill (anthropics/claude-agent-sdk-demos) pairs pdfplumber with pandas. Each non-empty table becomes a DataFrame through `pd.DataFrame(table[1:], columns=table[0])`, which treats the first row as the header. The DataFrames are joined by `pd.concat(all_tables, ignore_index=True)` and exported with `to_excel("extracted_tables.xlsx", index=False)`.

```python
import pandas as pd

with pdfplumber.open("document.pdf") as pdf:
    all_tables = []
    for page in pdf.pages:
        tables = page.extract_tables()
        for table in tables:
            if table:  # Check if table is not empty
                df = pd.DataFrame(table[1:], columns=table[0])
                all_tables.append(df)

# Combine all tables
if all_tables:
    combined_df = pd.concat(all_tables, ignore_index=True)
    combined_df.to_excel("extracted_tables.xlsx", index=False)
```